**Worked example: four requests, four short lists**

A small company runs a support agent on the Claude API and turns on OpenTelemetry tracing, which records each request as a trace made of spans (individual steps such as a model request or a tool use). Four people ask for different things, and the engineering lead matches each request to Anthropic's partner platforms, all of which can receive Claude OpenTelemetry traces.

The product manager says, "I want to see which of our users produced which traces." Mixpanel fits that wording most directly, since Claude OTel traces sent to Mixpanel are tied to your users. The lead also notes PostHog, an all-in-one platform for building successful products, as a candidate for the product team.

The on-call engineer says, "The agent misbehaves and I need to find out why." Sentry is aimed at debugging broken code and misbehaving agents, so it heads that list.

The agent developer says, "I'd like to monitor the agent and run simulations." Raindrop covers agent monitoring and simulations.

The platform engineer says, "I want AI traces and ordinary service telemetry handled by one production tool, and I care about securing the agent." Two names come up. Pydantic Logfire provides production-grade AI and general observability. Splunk is positioned to observe, evaluate, and secure agents.

The lead's final notes read: users, Mixpanel; product building, PostHog; debugging, Sentry; simulations, Raindrop; combined AI and general observability, Pydantic Logfire; agent security, Splunk.